A non-null `stop_details` on the Claude Managed Agents `session.status_idle` event appears only on refused turns, since every other turn has `null` there. The reverse doesn't hold: some turns that a safety classifier refused also have `null`. Python code that parses the event into a dictionary must guard the read of `stop_details.type`:

```python
details = event.get("stop_details")
detail_type = details["type"] if details is not None else None
```

When `detail_type` is `None`, check `stop_reason.type` for `"refusal"`. Managed Agents refusal reporting is in beta on the Claude API and Claude Platform on AWS.